**Q: I saw something called "MyBiils AI" in the Claude marketplace. What does it do, and is that really how the name is spelled?**

The listing's title reads "MyBiils AI", while its description calls the product MyBills AI. Both spellings refer to the same plugin in the Claude marketplace. It checks household bills in India from inside the chat and covers five kinds: electricity, water, piped gas, mobile postpaid and broadband. For a bill you look up, it shows the amount, the due date and the name on the bill. Payment happens outside Claude, on recip.to, through a link at the end of the reply when a bill is due.